**Keeping test traces away from the change proposer**

Train and held-out test transcripts sit together in `traces/`, since the eval runner for a Claude-powered app records one for each case. Sharing that folder wholesale during eval hill-climbing would expose test data. The safe approach filters the prior round's files by ID: a file matching `vN/traces/<id>_rep<k>.json` qualifies only if `_state.json.train_ids` contains its `<id>`. The qualifying paths are listed one by one, or the files are copied into a scratch directory, with an instruction that the rest of `traces/` is off-limits. The recipient of this filtered set is the analyzer subagent.